**Q: Looking at how claude-agent-sdk-python gets released: is it true that the jobs able to push to PyPI never call Claude?**

That is correct. In the anthropics/claude-agent-sdk-python repository, the publishing credentials are held by the `publish` and `release` jobs of `build-and-publish.yml`, and those two jobs do not call Claude. The credentials in question are the PyPI upload rights and the deploy key.

The upload rights come from trusted publishing, which PyPI grants only to jobs in the `production` environment. For that reason, the repository's CLAUDE.md says to keep jobs that call Claude out of the `production` environment, since that is where PyPI grants the right to upload.